**Sticky routing: what is stored**

Sticky routing in server-side fallback (beta) on the Claude API sends later turns of a conversation to the fallback model that answered. Its record consists of a hash of the conversation's start and the model's ID. The content itself isn't stored. Under zero data retention (ZDR), or with customer-managed encryption keys, nothing is recorded at all, so such requests get no sticky routing.